Out of curiosity, a developer at a fitness-coaching app, white-labeled for gyms, looks for records of Anthropic staff viewing data. She finds the record active for the gym-facing workspace and nothing for the staging workspace, and suspects a bug.

She is looking at Access Transparency, a Compliance API record of access to your data by Anthropic personnel, limited to what Access Transparency covers. In an organization that carries the traffic of customers offered Enterprise Frontier Safeguards (EFS), it turns on one workspace at a time. Turning on EFS for the gym workspace enabled it there only. Other workspaces get no records unless Access Transparency is already on for the whole organization.

The change is also permanent: once it turns on for a workspace, it stays on. This holds on Claude Platform, Claude Platform on AWS, and Claude Models on Google Cloud (Anthropic managed).